Exactly five rounds: that is how long a bike shop's script lets Claude Sonnet 5.5 work on a supplier's desktop ordering program. Large orders get cut off partway, and small ones finish with rounds to spare.

The computer use tool (`computer_toolset_20260801`) is driven by an agent loop whose end comes from Claude's response. Each pass runs the member tool calls in the response, which are the `tool_use` blocks with `"toolset_name": "computer"` and names such as `screenshot` or `type`. It then sends a `tool_result` block for each call back to the Claude API in a user message and reads the next response. The loop repeats until Claude returns no member tool calls.

For the shop's script, an empty list of computer calls replaces the count of five as the signal to stop. A turn with a failed action still has results to send, marked `is_error: true`.